The eval runner produced by `/author-commerce-evals`, a command in the commerce-builder Claude Code plugin, is a few hundred lines written in the project's own language. Its four parts are built in a fixed order. First comes the live executor, which runs cases and records outcomes. Scorers follow, one function per `expected` field of a case, each run over a recorded outcome. The judge is third, and replay with its baseline comes last.